`effort` is a Claude API parameter that steers thinking depth. Turning it down reduces how much Claude thinks overall and how many tokens a request uses. What it cannot do is promise a specific token count: a low setting is guidance, not a bound. When an application needs a limit that cannot be exceeded, it sets `max_tokens`, which caps thinking and response text combined for the request.